Lena freelances on short contracts and rarely gets access to a client's GitHub, ticket system or dashboards, so she doubts an engineering add-on will be much use to her. Anthropic's knowledge-work engineering plugin from `anthropics/knowledge-work-plugins` does not depend on that access. Every command and every skill in it works standalone, without any integrations: she pastes code, describes the system, or uploads files, and Claude works from what she supplies. Adding MCP connectors, which link Claude to outside tools, is what the plugin calls getting "supercharged." On a later, longer contract where the client lets Lena connect source control, `/review` can pull pull requests automatically instead of waiting for her to paste a diff.